**What can I actually put in the body when updating a plugin marketplace from Python? And can I clear the value later?**

Exactly one field: `default_installation_preference`. The Plugins API for Claude Enterprise organizations treats it as the only updatable field on a marketplace, and it is required. It holds the organization-wide installation value for plugins in the marketplace that have no setting of their own.

```python
import anthropic

client = anthropic.Anthropic()

marketplace = client.organization.plugin_marketplaces.update(
    "marketplace_01VbNcMxZaSdFgHjKlQwErTy",
    default_installation_preference="available",
)
print(marketplace.default_installation_preference)
```

Clearing it isn't possible. The field can't be returned to `null`, so a marketplace that has been given a default keeps one from then on, which matches how claude.ai behaves. You can still switch it to another value. The update needs an Enterprise Admin API key with `write:plugins` and an organization-owned marketplace.